**Two ways a fix is declined in the Claude Security plugin**

A unit in the Claude Security plugin's working record, `patches.json`, can have the status `declined` for different reasons. The plugin's patch specification illustrates two.

| | F3, path traversal in attachment download | F5, SQL injection via sort parameter |
| --- | --- | --- |
| What happened | the fix did not pass review | the exploit does not work at this revision |
| `confirmed` | omitted | `false` |
| Attack paths | one `still_reachable` path through the thumbnail handler | none recorded |

In F5, `confirmed: false` means the verifier named what in the pre-change code defeats the finding's exploit: the sort parameter only selects one of three constant column names, and the query is parameterised. The unit was therefore declined as not confirmed. A value of `true` is accepted and passed through to `patches.jsonl`, but it renders nothing. If a still-reachable path into other code is reported alongside `confirmed` false, it is recorded as `set_aside`.

F3 could not take `confirmed: false`. The script `patch_artifacts.py` refuses that value beside a `still_reachable` path, refuses it on any unit that is not declined, and refuses any `confirmed` that is not true or false. A refusal is meant to be corrected and the script rerun, never worked around.

Both units carry a `decline_reason`, a sentence the user can read explaining why no patch was written; `skipped_stale` units carry one too. Both also include the optional `recommendation`, which preserves the report's original fix advice for the user.

The rejected attempt in F3 is not kept. Its working tree and raw diff are gone after the run, and the declined note records what blocked it and the attempt's diffstat. No field points to a scratch directory or saved diff, since the whole working ground is deleted once the products exist.